What goes on the web host behind an agent identity issuer URL? For self-hosted Claude Managed Agents, it is a directory of public keys, placed at the hostname's root and delivered as `application/json`. The keys sit in its `.well-known/` subdirectory. You generate the directory with two environment variables, one for the issuer URL and one for the key path:

```bash
CMA_AGENT_IDENTITY__ISSUER=https://agents.example.com \
CMA_AGENT_IDENTITY__KEY_FILE=./agent-identity/signing-key.pem \
  ./cma-server export-issuer -out issuer-files
```

The subcommand is `export-issuer`, and its output is `issuer-files`. Creating and exporting a key a second time risks overwriting the one that receivers trust.